**Q: All I want is transcripts and some analytics, with nothing showing up in the participant list. An RTMS bot seems like the fit. Am I on the right track?**

You are. The RTMS example in the Zoom plugin, from Anthropic's knowledge-work-plugins repository, names passive transcription and analytics as the use case for an RTMS (Real-Time Media Streams) bot, which is a read-only service that subscribes to meeting media over WebSockets. The plugin recommends this kind of bot in four situations: you only need to observe or transcribe, you want minimal resource usage, you prefer invisible operation, or you are processing external meetings. That last case comes with a condition, since the plugin says external meetings are to be processed "with permission".